**What is the guard line in this Ruby lambda for?**

*I inherited this middleware for our `X-Api-Key` proxy. The first line looks redundant. Safe to delete?*

```ruby
send_x_api_key = lambda do |req, nxt|
  next nxt.call(req) unless req.headers["authorization"] == "Bearer #{api_key}"
  nxt.call(req.with(headers: {**req.headers.except("authorization"), "x-api-key" => api_key}))
end

client = Anthropic::Client.new(api_key: api_key, middleware: send_x_api_key)
```

Keep it. On Claude API version `2026-10-21`, the Anthropic Ruby SDK sends the API key in `Authorization`, and it drops that header when it follows a redirect to another origin. A redirect from `http` to `https` on the same host counts as another origin, so the key is dropped there too.

The guard passes along, unchanged, any request that doesn't carry the key, such as a redirected one. Only requests whose `authorization` header holds your key reach the second line, which moves the key to `x-api-key`.